Olena is writing a preferences screen for a desktop planner that connects to Zoom Calendar. The screen must show the signed-in person's calendar options and let them change one. Out of habit she adds an administrator suffix to every permission name on her list, then stops to check whether those names are all documented.

According to the granular scopes reference in the Zoom plugin (Anthropic's knowledge-work-plugins repository), they are not. For the authenticated user's Zoom Calendar settings, getting a specified setting uses the OAuth scope `calendar:read:setting`, and listing all settings uses `calendar:read:list_settings`. Both appear without an `:admin` variant. Only patching settings, meaning changing them, has two forms: `calendar:update:setting` or `calendar:update:setting:admin`. Olena removes the suffix from her two read scopes and keeps an update scope for the save button.